**`span.outcome_evaluation_start` and `span.outcome_evaluation_end`**

`span.outcome_evaluation_start` is emitted on a Managed Agents session stream (beta Claude API) when an outcome evaluation cycle begins. `span.outcome_evaluation_end` is emitted when the cycle completes, and it carries the verdict together with aggregate token usage. A verdict of `needs_revision` means that another evaluation cycle follows. The verdicts `satisfied`, `max_iterations_reached`, `failed` and `interrupted` are terminal, and no further evaluation cycles come after them.